**Tool Claude called just failed. What's the mechanism for errors?**

It is `is_error`. Handling Claude's tool calls on Claude Platform has three parts: parsing the `tool_use` blocks in which Claude calls a tool, formatting the `tool_result` responses, and handling errors with `is_error`. If you write the loop manually and, say, your weather lookup fails, `is_error` is what you use to deal with that failure.

You can also leave this to the SDK. The tool runner, in beta on every model, handles error wrapping along with the agentic loop and type safety. It is available in the Python, TypeScript, C#, Go, Java, PHP and Ruby SDKs.